Students using a history study app complain that the supporting quotes under each answer are only loosely related to the point. The developer has rewritten the "quote your evidence" instruction several times and wants a better way to get the passage that actually matters.

The Claude API's citations feature is the alternative to try. In Anthropic's evaluations, it is significantly more likely to cite the most relevant quotes from documents than purely prompt-based approaches, meaning ones that rely only on instructions to cite. To switch, the developer moves each textbook chapter into a `document` block in the Messages API request and sets `citations.enabled=true` on it. Claude then returns claims along with the citations supporting them. All active Claude models support the feature.